**What do I get back when I fetch one chat's messages from the Compliance API?**

*I have chat IDs from the list call. If I fetch the messages, do I also need to join the metadata back in myself?*

No join is needed. Get chat messages (`GET /v1/compliance/apps/chats/{chat_id}/messages`), part of the Compliance API for Claude Enterprise organizations, returns the chat's metadata alongside its messages. Top-level fields include `id`, `name`, `created_at`, `updated_at`, `deleted_at`, `href`, `model`, `organization_uuid`, `project_id`, `user` and `tags`. The messages arrive in a `chat_messages` array sorted by `created_at`. Authenticate with a Compliance Access Key that has the `read:compliance_user_data` scope:

```bash
curl --fail-with-body -sS \
  "https://api.anthropic.com/v1/compliance/apps/chats/claude_chat_01H5CWunD7RpVJ5bHa8RCkja/messages" \
  -H "x-api-key: $ANTHROPIC_COMPLIANCE_ACCESS_KEY" \
  -H "anthropic-version: 2026-10-21"
```